Credentials and settings reach MCP servers as environment variable references in a sample Claude Code plugin from Anthropic's anthropics/claude-plugins-official repository, and a fallback value is supplied by writing `${VAR:-default}`. Both patterns sit in the `env` objects of `.mcp.json` in enterprise-devops, the plugin in the advanced example of plugin-dev's plugin-structure skill. The first line below, from the github-actions server, is a plain reference; the second, from the kubernetes server, falls back to `default`.

```json
"GITHUB_TOKEN": "${GITHUB_TOKEN}"
"K8S_NAMESPACE": "${K8S_NAMESPACE:-default}"
```